The dollar value of a startup's crypto holdings fell since the last data collection, and the CFO asks whether tokens left the wallets or the market simply moved.

According to the tres-report-advisor catalog in the TRES Finance plugin for Claude Code, this is price impact analysis, one of the listed uses of the TRES Finance Balance Trends report (`BALANCE_TRENDS`): isolating price movement from quantity movement. The report compares the current snapshot with the previous data collection cycle and shows Amount Change (T), in token units, next to Fiat Value Change ($), so the two kinds of movement can be read separately.

The catalog names three other uses for the same report: anomaly detection, meaning spotting unexpected changes; daily monitoring; and board reporting with a comparison already built in.